**Q: I've been through the eight subagent templates in the claude-automation-recommender skill, and it looks like migration-helper is the only one not on sonnet. Is that true, and why?**

You read it correctly. Seven of the eight templates in this claude-code-setup plugin skill use sonnet, while migration-helper uses opus, with the reason given as "complex reasoning needed".

The agent is meant for framework and version migrations, which it plans and executes incrementally. The skill recommends it when the framework version is very old and a major upgrade is needed, when deprecation warnings signal that breaking changes are coming, or when refactoring with architectural changes is planned. Its tools are Read, Write, Grep, Glob and Bash.